**The built-in SSH client as a fallback in Claude Desktop**

Claude Desktop's built-in SSH client takes over when the device can't start the OpenSSH client, provided two conditions hold: `sshTransport`, the setting that chooses the client, is unset or `auto`, and `sshClientPath`, the setting that pins an `ssh` program, is unset. The built-in client then makes every connection for SSH remote sessions until Claude Desktop restarts.